**Does old local data carry over by default?**

Two admins at sister companies compare notes after reconfiguring Claude Desktop on 3P, the desktop app that runs on a third-party provider. On Ana's computers, sessions from the earlier setup appeared without any action. On Kwame's, nothing did.

The difference is the default for automatic import of earlier third-party sessions, which brings over local data such as sessions, projects, and memory from a previous 3P configuration. Ana's company uses the Enterprise Admin Console, where it's on by default under Capabilities > Claude.ai data import > Automatically import earlier third-party sessions. Kwame's company delivers settings through a bootstrap server. Outside the console, the feature runs only if an organization ID is configured and an admin sets `automatic3pImport`. Kwame needs both. In neither case does it bring over claude.ai history, which needs the import wizard.